**Does giving Claude a wrapper tool for multiple calls actually change what it does? I'm skeptical.**

According to the Claude Academy course "Claude with Google Cloud's Vertex AI", it does. The wrapper is called a batch tool: a developer-defined tool named `batch_tool` that accepts a list of other tool calls. With it implemented, Claude is much more likely to group related operations together.

In the course's example, a user asks for two reminders. Rather than making a separate request for each, Claude answers with one `batch_tool` call that contains two `set_reminder` invocations, one for "Dr appt" and one for "Taxes due". The claim is "much more likely", which is not a guarantee that every request gets batched.